The Apollo MCP Server, which powers the Apollo plugin for Claude Code and Cowork, supports OAuth authentication. Once the plugin is installed, the user runs this command in Claude Code or Cowork:

```
/mcp
```

Next, the user selects the **Apollo** server, clicks **Authenticate**, and completes the Apollo.io login in the browser. All of the plugin's commands are then ready to use.